**Q: Haiku, Fable, Mythos: do any of them work with remote MCP servers through the Messages API?**

All three families have supported models. The feature in question is the MCP connector, which is in beta and connects Claude to remote Model Context Protocol servers with no separate MCP client.

- **Haiku:** `claude-haiku-5-5` and `claude-haiku-4-5-20251001`
- **Fable:** `claude-fable-5-2`, `claude-fable-5-1` and `claude-fable-5`
- **Mythos:** `claude-mythos-5-2`, `claude-mythos-5-1`, `claude-mythos-5` and `claude-mythos-preview`

These nine model IDs come in addition to the Opus and Sonnet models that the connector supports, such as `claude-opus-5-6` and `claude-sonnet-5-6`. Put the ID you choose in the request's `model` parameter.